# Troubleshooting: Some Claude Code Sessions Start Without the Console's Hook

**Symptom.** A hook is set in the JSON on the Enterprise Admin Console's **Claude Code** page, yet some Claude Code sessions seem to run without it. The organization already receives Claude Code log events in its own OpenTelemetry collector.

**Find the sessions.** Every record carries `session.id`, so events can be matched by session. Select each session that has a `claude_code.managed_settings_resolved` event with `managed_settings.trigger` equal to `startup` and has no `claude_code.hook_registered` event for the hook. A query on the `event.name` attribute uses the names without the `claude_code.` prefix, while the record's body has the full name. The startup event also tells whether the console settings were received: they were if `managed_settings.sources` includes `remote`.

**Group by version.** The Claude Code version is `service.version` on the record's resource.

* *Before 2.1.336*: these versions ignore console hooks. They also omit `host.name`, so identify them by `process.owner` or `enduser.id`. The `enduser.id` attribute is absent when **End-user attribution** is off.
* *2.1.336 or later*: one cause is a computer that doesn't accept the organization's commands. A computer applies console `hooks` only if it accepts them.

**If the query finds nothing.** An empty result doesn't prove full coverage, because a session that sends no telemetry never reaches the collector. A signed-out developer is one such case, and that developer's sessions run without the console's hooks even on a computer whose name appears in the collector. Compare the computers in the collector with the organization's own list of computers.